**Could a longer subject that merely starts with my object ID sneak past `subject_prefix` in an Azure-to-Claude federation rule?**

Not for Microsoft Entra managed identities, provided you enter all 36 characters. Their `sub` values are fixed-length canonical GUIDs, so no longer subject exists for the prefix to match, and the full object ID matches only that one subject.

In Anthropic's Workload Identity Federation, `subject_prefix` matches the token's subject and can be used in addition to the `claims` map or instead of it. The exact-match behavior comes from Entra's subject format and is not a property of `subject_prefix` in general, so don't assume it for other subject formats. A partial GUID or a wildcard loses the guarantee even with Entra and matches more identities than intended.